**Suppose an outage could have been avoided by a fix that an older postmortem already asked for. Under the "Ship Your First Managed Agent" workshop's conventions, the new write-up is supposed to point that out, correct?**

Correct, and it also has to link back. The file `memory-seed/postmortem-conventions.md` in the anthropics/cwc-workshops repository says: "If a follow-up from an earlier postmortem would have prevented this one, say so and link the earlier incident." The rule is conditional. It applies when the earlier follow-up would have prevented the current incident, and in that case the postmortem both states this and includes a link to the earlier incident.